# Side by side: `read:plugins` and `read:org_audit`

Two of the scopes that let a key read the Plugins API look alike at first. Both apply to Claude Enterprise organizations, and neither allows a write. They part ways on validation, on other APIs, and on how many organizations a key can see.

| Question | `read:plugins` | `read:org_audit` |
| --- | --- | --- |
| All Plugins API `GET` endpoints? | Yes | Yes |
| Archive downloads? | Yes | Yes |
| Marketplace validation? | Yes | No |
| User management and Compliance API read endpoints? | Not part of this scope | Yes |
| Linked organizations under one parent? | No, only where the key was created | Yes, if the key was created for all linked organizations |

**Validation.** Checking marketplace content before connecting it uses `POST /v1/organizations/plugin_marketplaces/validate_repository` or `validate_archive` under the same path. Although these are `POST` calls, `read:plugins` covers them. `read:org_audit`, the read-only scope for security-audit integrations, does not.

**Organizations.** A `read:plugins` key is tied to its home organization, as a `write:plugins` key is. A `read:org_audit` key made for all linked organizations can additionally read any of them that has access to the Plugins API. `read:compliance_org_data` keys created that way share this ability.

**What is identical.** Picking the narrower-sounding scope does not keep a key away from members' own plugins. Members can have personal marketplaces, and both scopes can download the files of plugins stored there, even files hidden from claude.ai's admin settings. `read:compliance_org_data` is a third scope with that power. The Compliance API Activity Feed can carry a record of these downloads, with no guarantee that it will.